**For optional join fields in Zoom's Web Client View, I leave the key out entirely when I have no value, rather than setting it to `undefined`. Is that the right approach?**

It is. The zoom-meeting-sdk-web-client-view skill in the partner-built Zoom plugin says that optional keys such as `userEmail`, `tk` and `zak` should not be passed to `ZoomMtg.join()` with `undefined` values. Build a payload first, then attach those keys only when they are non-empty strings:

```javascript
const joinPayload = {
  signature: signature,
  meetingNumber: meetingNumber,
  userName: userName,
  passWord: passWord
};

if (typeof userEmail === 'string' && userEmail !== '') {
  joinPayload.userEmail = userEmail;
}

ZoomMtg.join(joinPayload);
```

Apply the same check to `tk` and `zak`. An empty string fails the condition too, so that key also stays out of the payload.